Collectors use a chat bot, written in Rust, to ask what their trading cards are worth. Prices come from a hosted server that exposes lookup tools at a URL. The bot's author has spent an evening hunting through the Anthropic Rust SDK for a function that wraps those tools for Claude.

No such function exists there: the Rust SDK doesn't have client-side MCP helpers, the converters between Model Context Protocol (MCP) types and Claude API types that other Anthropic SDKs offer. From Rust, a remote server's tools are reached through the `mcp_servers` API parameter of the MCP connector, which needs no separate MCP client. The request body includes the server and a matching toolset:

```json
{
  "mcp_servers": [
    {
      "type": "url",
      "url": "https://example-server.modelcontextprotocol.io/sse",
      "name": "card-prices",
      "authorization_token": "YOUR_TOKEN"
    }
  ],
  "tools": [{"type": "mcp_toolset", "mcp_server_name": "card-prices"}]
}
```

The connector is in beta, with the header `mcp-client-2026-11-21`.